**Reading a new agent proxy rule in the Claude Compliance API**

An agent proxy rule decides what happens to a session's outbound requests that match it. When one is created, the Compliance API's activity feed (`GET /v1/compliance/activities`) records a `ccr_agent_proxy_rule_created` activity. Its fields answer two questions: which requests the rule matches, and what it does to the ones it allows.

*Matching.* The `methods` array holds HTTP methods such as `GET`. An empty array is the broadest setting, because it means the rule matches every method. The `ports` array holds TCP port numbers such as 443. It includes at most 100 entries, and the boolean `ports_truncated` shows when the configured set is larger than what was included.

*Changes to allowed requests.* The `mutation_kinds` array summarizes the kinds of change the rule makes, and it names each kind only once. The possible values are:

- `"inject_credential"`
- `"route_to"`
- `"set_header"`
- `"strip_header"`
- `"unspecified"`

Two optional fields add identifiers. The first, `injected_credential_id`, names the managed credential that the rule adds to allowed requests, with a value like "apc_01HX...". It is unset when the rule adds none. The second, `route_to_destination_id`, names a configured destination, with a value like "apd_01HX...", that receives allowed requests in place of the host they name. A rule that reroutes nothing leaves it unset.

Consider a record with `methods` empty, `ports` equal to `[443]`, `ports_truncated` false, `mutation_kinds` equal to `["inject_credential"]`, an `injected_credential_id` and no `route_to_destination_id`. It describes a rule that matches all HTTP methods on port 443, attaches the named credential to the requests it allows, and does not reroute them.